The Download Plugin Version Archive endpoint in Anthropic's Plugins API (for Claude Enterprise organizations) reaches beyond organization-owned plugins. Every read scope it accepts, namely `read:plugins`, `read:org_audit` and `read:compliance_org_data`, can download the files of plugins that sit in members' personal marketplaces. This access covers files that claude.ai's admin settings do not show. The `read:compliance_org_data` scope is accepted only while the Compliance API is enabled.